Decagon, which builds AI customer support agents with Claude, saw higher customer satisfaction, according to Anthropic's Decagon case study. The case study attributed this to Claude's ability to follow complex instructions and policies exactly. It also reported an internal result: Decagon decreased its own customer support volume, which freed time and resources for growing its business.